**Q: I'm brand new to this and don't have much time. Is there a short intro that shows how to make a presentation with Claude?**

There is. Claude Academy has a tutorial called "Building a PowerPoint with Claude," which is a 4-minute video. It walks through the basics of Claude for PowerPoint, also called Claude in PowerPoint, the product that lets you build and edit presentations without leaving the PowerPoint app. The video covers three things: creating a new deck from a prompt, editing slide content, and keeping everything on-brand from the start. A prompt is your description of what you need, and Claude uses it to generate slides that match your brand guidelines.